`lib/chat.ts` in Deal Desk is the reducer that converts Claude Managed Agents events into chat messages. Alongside it, `lib/anthropic.ts` contains the Anthropic client and looks up IDs from `.env`. Deal Desk is Anthropic's workshop sample in the anthropics/cwc-workshops repository, and since its lib code is identical in `starter/` and `solution/`, both files are the same in the two apps.